# When a second member helps, and when one does harm

Asking a colleague is a natural response to a blocked save on the Security posture page in claude.ai. Whether it is wise depends on the message about the attestation's comment. An attestation is the value saved on a control.

## Asking helps: "This attestation may have a comment that couldn't be loaded."

If a reload has not ended this message, ask another member who can attest whether it appears for them. The answer helps separate two causes:

- **They do not see it.** The page probably failed to load the comments for you alone.
- **They see it too.** One stored comment may be unloadable. Because the organization's comments load as a group, every member then gets the message. Reloading might not end it, and the page does not point to the comment.

The colleague need not be an Owner, because the message is unrelated to role and an Owner might get it as well. It also appears on attestations that have no comment. When it persists after a reload, contact your Anthropic account team and do not clear anything.

## Asking harms: "This control's attestation has a comment that this page no longer shows for your organization"

Here, nobody should repeat the save. The refusal can apply to all members who can attest, an Owner included, and a reload does not end it. Worse, the page sometimes lets the save through, which can delete the comment unseen.

A colleague cannot look the comment up for you either. It is unreadable to the whole organization on the page, in the downloaded report, and through the Compliance API. Contact your Anthropic account team instead.